**Where `await` is newly required in async Claude API code**

Async Python code that asks the Claude API client for the raw HTTP response breaks after an upgrade to `anthropic` 1.x until four calls are awaited: parsing, JSON decoding, reading text and reading the content. Attribute access changes for sync code as well, with `.text()` replacing `.text` and `.read()` replacing `.content`, and type hints naming `LegacyAPIResponse` need a replacement. All of these edits apply to results obtained through `.with_raw_response`.

```python
# response: an async .with_raw_response result
parsed = await response.parse()
payload = await response.json()
text = await response.text()
data = await response.read()
```